Imagine that transcripts for one organization fail on every attempt while those of its linked organizations download normally from the Compliance API, and session metadata still loads for all of them. If the failing organization uses a customer-managed encryption key, halt the walk through its transcripts and look at the key's status in your key management service. That pattern on the local session messages endpoint is the persistent form of the 503 "Captured content is temporarily unavailable. Try again shortly."